The workshop is over, and an instructor named Hana wants to remove the demo agent she created for it. She ran the Chat SDK × Claude Managed Agents quickstart, whose setup step gave her an agent ID and an environment ID that she stored in `.env`. One command archives both:

```bash
node --env-file-if-exists=.env --input-type=module -e 'const client = new (await import("@anthropic-ai/sdk")).default();
await client.beta.agents.archive(process.env.CLAUDE_AGENT_ID);
await client.beta.environments.archive(process.env.CLAUDE_ENVIRONMENT_ID);'
```

It loads `.env` if the file exists, creates an Anthropic client, and archives the agent named by `CLAUDE_AGENT_ID` and the environment named by `CLAUDE_ENVIRONMENT_ID`.

Hana should run it only when she is done with the demo, because archiving is permanent. Archiving the agent also hides its sessions from the sidebar, so the conversations from the workshop will no longer be listed there.